The default workspace's spend limit on Claude Platform has gaps: it might not count or stop some usage in that workspace. The affected usage includes the Claude Console (playground, for example) and Claude Managed Agents sessions. It also includes Claude Code or Claude Desktop when a member signs in with a Claude Console account and uses the default workspace. All of this usage falls under the organization's spend limit.